**I'm about to test my Okta service app for Claude API federation with a plain `client_credentials` request in Python. Is there an app setting I should look at first?**

Look at the Demonstrating Proof of Possession (DPoP) requirement. For a Workload Identity Federation token request like this one, you might need to disable DPoP on the Okta application:

```python
import os
import httpx2

response = httpx2.post(
    f"{os.environ['OKTA_ISSUER']}/v1/token",
    data={
        "grant_type": "client_credentials",
        "scope": "anthropic.access",
        "client_assertion_type": "urn:ietf:params:oauth:client-assertion-type:jwt-bearer",
        "client_assertion": build_signed_client_assertion(),
    },
)
```

Here `build_signed_client_assertion()` stands for your code that builds the RFC 7523 client assertion JWT, signed with the Okta app's private key. Before carrying a DPoP change into production, confirm that the setup meets your organization's security requirements.